**`queryParameters` with `NAMED` mode in BigQuery**

`queryParameters` is the list of parameters in a BigQuery query job configuration. When `parameterMode` is `NAMED`, each entry has a `name`, a `parameterType` and a `parameterValue`, as in this example from the bigquery-api skill of claude-tag-plugins:

```json
"parameterMode": "NAMED",
"queryParameters": [
  {"name": "x", "parameterType": {"type": "INT64"}, "parameterValue": {"value": "42"}}
]
```

Array parameters use `parameterType.arrayType` with `parameterValue.arrayValues`, and struct parameters use `parameterType.structTypes` with `parameterValue.structValues`.